For AWS, the `subject_prefix` of a Claude Workload Identity Federation (WIF) rule should be as specific as the workload allows. The normal value is the exact IAM role ARN, such as `arn:aws:iam::123456789012:role/inference-worker`. A broader value like `arn:aws:iam::123456789012:role/*` is appropriate only when multiple IAM roles are meant to map to the same Anthropic service account.